`@name` given to `mcpdo connect` sets the name of an ad-hoc connection in the experimental `mcpdo` client for Model Context Protocol (MCP) servers:

```bash
mcpdo connect @api https://example.com/mcp
```

Without it, an ad-hoc connection is named after its first token, which may be `node`, `docker`, or the URL itself. A connection opened from a catalog entry is named after that entry.